A newly hired privacy program manager at a furniture retailer has to draft her first assessment of a product change. She doesn't know how long these documents usually run on her team or whose approval they need.

Anthropic's claude-for-legal repository includes a privacy-legal plugin, and its pia-generation skill writes Privacy Impact Assessments (PIAs) in a team's own format. The skill tells Claude to read the `## PIA house style` section of this configuration file:

```
~/.claude/plugins/config/claude-for-legal/privacy-legal/CLAUDE.md
```

Four things are recorded there: what triggers a PIA for this team, the structure template extracted from the seed PIA, the typical depth, and who signs off. The seed PIA is an assessment the team is happy with, which the plugin reads during its first-run cold-start interview. Her questions about depth and approval are answered in that part of the file.